Trying to learn why a library-catalog search service can't log in to the Claude API, a developer is about to copy its identity token into an online JWT viewer. That token is a JWT-SVID, issued by Idira Secure Workload Access (SWA) and exchanged for an Anthropic access token through Workload Identity Federation. It is a live credential, so it must not be pasted into a web-based decoder.

Decode it where the workload runs, which shows what SWA issues to that workload. In Kubernetes, use `kubectl exec` to run the decoding command in the application container. On virtual machines and bare-metal hosts, run the command as the workload's user. The fields worth reading are the `iss`, `sub` and `aud` claims, plus the lifetime computed as `exp` minus `iat`.